Intuit Developer, a plugin in the Claude marketplace, guides users through the onboarding flow for a first QuickBooks API call. Its listing names nine parts of that flow: developer authentication, workspace selection, app setup, scope selection, OAuth setup, sandbox setup, API discovery, endpoint details and first request generation. The list begins with authenticating the developer and ends with generating the first request.